**Tired of pasting brand guidelines into every Claude chat**

*Honestly, I paste our brand guide and approved taglines into Claude five times a day. There has to be a better way, surely?*

Create a project. A Claude project keeps the files and instructions you reuse in one place, and each chat you start inside it uses them. Put your brand guidelines and approved lines in a brand project, and chats there include them without any pasting. Remember to start new launch chats in that project, since those are the chats that use its files. A project doesn't have to cover the whole brand, either: you could make one for a single launch or for a long-running campaign.